A backend developer uses Claude Code at work and claude.ai in the browser. She wants to find the notes Claude carries between conversations and keeps looking for one shared place in both products.

The location depends on the product. This feature is written memory, meaning notes that Claude records and reads back later, and Claude products implement it differently. Claude Code reads CLAUDE.md files throughout a codebase, so for coding work she should look for those files in her repository. On claude.ai, memory is kept in the settings, so that is where she should look for her chats.

Only the storage spot differs. In both products, Claude writes important information down, and a later instance of Claude reads it back at the start of the next conversation.